An `injection failed` error (HTTP 502) in Claude Tag's federated agent access may have no matching log entry at first, so allow for log delivery delay before concluding there was no attempt. Two exceptions can explain a lasting gap: Claude reused AWS credentials from an earlier sign-in, or Google refused the exchange without logging it. Otherwise, if your logs show no attempt at the time of the request and the reason doesn't say the sign-in was refused, the identity token wasn't issued. Contact Anthropic in that case.